A phishing-simulation product shows "Program enabled" whenever a customer's Anthropic program entry isn't empty. One customer who was turned down now sees that banner.

The check is too loose. On Claude Platform, each key in a user profile's `programs` field holds either `null` or an object. `null` means Anthropic has no status to report for that program. An object carries a `status`, which is `active` when the program applies to the user profile and otherwise `pending` or `rejected`. A rejected entry is therefore not empty:

```json
{
  "cyber": {"status": "rejected"},
  "efs": null
}
```

The banner should appear only when the value is an object and its `status` equals `active`. If every key is `null` for every customer, the cause may be that Anthropic hasn't enabled programs for the platform's organization.